**An old key found in an inherited repository**

Leila takes over a project whose Claude Code settings contain `"disableArtifact": true`. She wants Claude to publish results as web pages again, so she flips the value to `false` and wonders whether that is the correct edit.

The key concerns the Artifact tool, which publishes session output as a private web page on claude.ai. `disableArtifact` is deprecated and has been replaced by `enableArtifact`. Claude Code still honors `disableArtifact: true`, treating it as equivalent to `enableArtifact: false`, but it ignores `disableArtifact: false`. To leave the tool on, Leila should remove the key. With `disableArtifact` unset, the tool follows her account's availability.

Should the team later want the tool off, the current way to write that is:

```json
{
  "enableArtifact": false
}
```